`-32002`, the custom RESOURCE_NOT_FOUND code that several Model Context Protocol (MCP) SDKs used, was rejected by MCP proposal SEP-2164, created on 2026-01-28. The objection concerned its numeric range. The value lies in the JSON-RPC "server error" block from `-32000` to `-32099`, which JSON-RPC reserves for implementation-defined server errors and does not intend for protocol-level semantics. SEP-2164 chose `-32602` (Invalid Params) as the resource-not-found code in its place.